A legal-history researcher's agent on Claude Haiku 4.5 indexes centuries of scanned court rolls. Each time its context window refreshes, the developer pastes in a hand-written note about which volumes are finished, and would like the handoff to stop depending on a person.

Claude Platform's memory tool fits this handoff, because it pairs well with context awareness for managing transitions between context windows. Context awareness means that a model tracks its remaining context window during a conversation and manages tasks against the space left. Only Claude Haiku 4.5 and Claude Sonnet 4.5 have it, and Claude Sonnet 4.5 is retired on Anthropic-operated platforms, while partner-operated platforms set their own schedules.

The developer gives the agent the memory tool and prompts it to use that memory in time:

```text
As you approach your token budget limit, save your current progress and state
to memory before the context window refreshes.
```